Mythos has four model IDs that work with structured outputs on Claude Platform: `claude-mythos-preview`, `claude-mythos-5`, `claude-mythos-5-1` and `claude-mythos-5-2`. Fable has three: `claude-fable-5`, `claude-fable-5-1` and `claude-fable-5-2`. Structured outputs are a stable feature in which the developer sends a JSON schema with the request and the response follows it, such as a schema for an API response body.